Rescuing a conversation that was edited and now fails with `Invalid signature in thinking block` (HTTP 400, Claude API) starts with a look at its roles. A history containing `role: "system"` messages, or two consecutive messages of one role, must lose every thinking block. Any other history loses only the named block and the thinking blocks that follow it. Text and tool calls remain either way. A request with thinking on has a second choice, `prefix_mismatch_behavior: "drop_block"`, which cannot be combined with Claude Sonnet 5.5's thinking-off mode `between_tools`. Both routes are a single recovery, after which history stays append-only.